**How does the Enterprise Frontier Safeguards application differ for the public sector?**

A public body, such as a government agency, identifies itself with a government web page that names it. It can skip three items that companies provide in the Enterprise Frontier Safeguards (in beta) application: the finance figure, the majority owner and the registration details. The registration shortcut has an exception. A separate legal entity still gives its registration details, and so does a lab, enterprise or fund that a government owns or controls. Should the Verification Portal ask your agency for a business check, talk to your account team or Anthropic support before you start it. Each government agency applies separately.